**Q: Are there deadlines attached to Enterprise Frontier Safeguards? Someone mentioned 48 hours.**

There are several. Before you accept the terms for Enterprise Frontier Safeguards (EFS, in beta on Claude Platform), Anthropic's Verification Portal can ask you to confirm that your company will do the following:

- Respond to Anthropic's alerts within 48 hours, then report back within 7 days.
- Use phishing-resistant multi-factor authentication.
- Separate traffic with workspaces within 2 weeks, for **Internal use** (only your team uses Claude).
- Separate traffic with user profiles before serving customers, for **Customer use** (people outside your business use your product or service).

If you're unsure what a requirement covers, ask your Anthropic account team or contact support before you accept.